**We run ClickPipes in ClickHouse Cloud. Does the Claude integration see those, and which tools cover them?**

The ClickHouse connector for Claude lets you inspect ClickPipe configurations. Two of its tools carry the ClickPipe name: `list_clickpipes` and `get_clickpipe`. The Claude marketplace listing uses the word "inspect" for this capability and places it alongside monitoring service backups and reviewing billing costs. As with the connector's other features, you work through natural conversation, so you could ask Claude to list your ClickPipes and then ask about the configuration of one of them.